An application that shows a list of pages Claude consulted, each with a timestamp, can build it from the Messages API response on Claude Platform. Look through the response for blocks of type `web_fetch_tool_result`, which the web fetch tool produces. When a fetch worked, that block's `content` has the type `web_fetch_result`. The address for the list comes from its `url` field, the timestamp comes from `retrieved_at`, and the page itself is the document block stored under the nested `content` field.